**Q: I'm new to coding assistants and keep hearing the name Tabnine. How would someone at the company explain what it's for?**

Brandon Jung, Tabnine's VP of Ecosystem, gave a short description in Anthropic's case study on the company: "Think of it as delivering the right suggestion at the right time in the right place. It can help you write, explain, and test code." In day-to-day terms, the case study says that Tabnine helps developers with tasks like debugging and deciphering API documentation, the reference material that describes how to use a programming interface. Tabnine is an AI coding assistant, and it uses Claude to provide its explanations, suggestions and code generation.